`signature_delta` is the last delta in a streamed thinking block from the Claude Messages API, and it carries the signature that the API uses to verify the block's integrity. With summarized thinking, the block opens with empty `thinking` and `signature` fields, streams `thinking_delta` text, sends the signature, and closes. The `text` block takes the next index. This shortened `claude-opus-5-6` example later finishes with the `stop_reason` `end_turn`.

```sse
event: content_block_start
data: {"type": "content_block_start", "index": 0, "content_block": {"type": "thinking", "thinking": "", "signature": ""}}

event: content_block_delta
data: {"type": "content_block_delta", "index": 0, "delta": {"type": "thinking_delta", "thinking": "I need to plan a zero-downtime move of the 2TB orders table, but the database and target aren't specified. I'll state my assumptions and lay out a plan with branches for the likely cases."}}

event: content_block_delta
data: {"type": "content_block_delta", "index": 0, "delta": {"type": "signature_delta", "signature": "EqQBCgIYAhIM1gbcDa9GJwZA2b3hGgxBdjrkzLoky3dl1pkiMOYds..."}}

event: content_block_stop
data: {"type": "content_block_stop", "index": 0}

event: content_block_start
data: {"type": "content_block_start", "index": 1, "content_block": {"type": "text", "text": ""}}
```